The `mcp_directory_server_published` activity in the Claude Compliance API states that the organization published its approved MCP directory listing. It is one of the activity types returned by `GET /v1/compliance/activities`. Two string fields describe the listing: `mcp_directory_server_id` identifies it, and `mcp_directory_server_name` gives its display name. An `actor` field is part of the activity too.